**How the clear confirmation follows the refusal message**

The confirmation shown before clearing an attestation on claude.ai's Security posture page usually reflects the refusal you received. When your organization cannot see the comment, it says nothing about the comment. When a comment could not be loaded, it adds "Clearing also deletes any comment that couldn't be loaded." For an accepted risk on an automatic or information-only control, that sentence says "reason." An exception covers Accepted risk or Failed attestations on an automatic control that are noted as not in effect because the check passes.